**Applicable endpoint for advisor tool data handling**

`/v1/messages` is the endpoint to which the advisor tool's data handling terms apply, on the condition that the request uses the `advisor` tool. That beta tool lets an executor model consult a higher-intelligence advisor model during generation. For such requests, two terms hold. They are eligible for zero data retention, with restrictions for Covered Models (Claude Opus 5.6 is one), and they are not HIPAA eligible.